To address how AI is changing the way software gets built, and what engineering leaders should expect in 2026, Anthropic analyzed patterns emerging across the industry. The result was a set of eight trends that the company predicted would define agentic coding (building software with AI agents that write code) that year. Those predictions make up the 2026 Agentic Coding Trends Report, which Anthropic introduced on January 21, 2026, in an article titled "Eight trends defining how software gets built in 2026."